**Q: I teach third grade and keep hearing I should "get better at AI." Does Anthropic have any training made for school teachers rather than programmers?**

Yes. Claude Academy offers a course called "AI Fluency for pK–12 educators," written for pK–12 educators and staff. It builds practical skills for collaborating with AI through the 4D Framework, which stands for Delegation, Description, Discernment and Diligence, and it explores how that framework applies to common tasks in education. The course takes a human-centered approach: the goal is for you to support student learning with AI while staying true to your mission and values.